`List*` and `Get*`, as IAM wildcards on Claude Platform on AWS, cover account and organization records as well as workspace content. A principal holding them can read each agent, each environment, all user profiles in the account, and the organization's usage and cost data. The organization's Activity Feed is also readable, but only if the Compliance API is on. The wildcards come with `AnthropicReadOnlyAccess`, `AnthropicInferenceAccess` and `AnthropicLimitedAccess`.